A chief operating officer has watched her company's AI trials stay small for a long time, and she is curious how a firm describes itself once it has moved beyond experiments. Marco Di Dio Roccazzella, Global Managing Director of JAKALA's Data and AI Business Line, gave his version in Anthropic's case study. "AI at JAKALA is not a pilot anymore," he said. "It is the default operating mode of the company."

JAKALA is a data and AI company headquartered in Milan with more than 3,600 people. Behind his statement are two tracks. Claude Enterprise is deployed to more than 3,000 employees, including data scientists, AI consultants, planners, platform engineers and corporate functions. Separately, a network of production agents built on the Claude Agent SDK works in client environments.